**Q: I'm new to Python tooling. Why does the workshop's τ-bench guide care so much about not mixing `uv` and `pip`?**

The τ-bench setup guide in Anthropic's anthropics/cwc-workshops repository sorts installers into two kinds. `uv`, `poetry`, `hatch` and `conda` manage their own environment, while `pip` and `conda install` mutate whatever environment is active. The guide says the two kinds are not interchangeable: mixing them silently installs a package into the wrong place, and the failure surfaces later as an import error rather than at install time. Its general principle is to install and execute through the same path, and to verify through that path too. In the guide's words, "A package that imports fine in one environment proves nothing about another."